The Breezing connector for Claude exposes tools for the companies, contacts, assets and active issues held in Breezing, a crypto accounting product. Company tools include `companies_list`, `company_get` and `company_update`. Contact tools include `contacts_create`, `contacts_get`, `contacts_list` and `contacts_update`. Assets have `assets_list` and `assets_update`, and issues have `active_issues_list` and `active_issues_refresh`.